The reserved keys of `_meta`, the metadata field in the Model Context Protocol (MCP) specification 2026-07-28, each have a defined role. `progressToken` opts a request into progress notifications. `io.modelcontextprotocol/protocolVersion` gives the protocol version for a request, `io.modelcontextprotocol/clientInfo` the client name and version, and `io.modelcontextprotocol/clientCapabilities` the client capabilities relevant to a request. `io.modelcontextprotocol/logLevel` sets the minimum log level the server should emit for a request. `io.modelcontextprotocol/serverInfo` gives the server name and version, and `io.modelcontextprotocol/subscriptionId` correlates a notification with its originating subscription. `traceparent`, `tracestate` and `baggage` propagate OpenTelemetry trace context.